**Q: I've got a few million product descriptions to run through Claude, no rush on results, so I'll use the Message Batches API. How do I find out what the discount is before I budget it?**

Open the full price list at https://platform.claude.com/docs/en/about-claude/pricing. Batch discounts are included there, which is what you need for estimating a batch workload on Claude.

As a worked example, take Claude Sonnet 5. Its base prices are $2 per million input tokens and $10 per million output tokens, and the Batch API gives a 50% discount on both input and output. That works out to $1 and $5 per million tokens. If your job will also use prompt caching, the same Pricing page carries those rates.